**If a token matches two groups, does the first `roles` entry win?**

*I assumed the `roles` list in my self-hosted Claude Managed Agents `auth.issuers` entry is read top to bottom. I'm also unsure how `issuer_url` and `audiences` relate to the token.*

Order isn't what decides it: the highest matching role wins. Each `roles` entry maps a group to `admin`, `developer`, or `user`, so someone in both an admin group and a developer group becomes `admin`.

The other two fields correspond to claims in the OpenID Connect token. `issuer_url` has to be equal to the token's `iss` claim. `audiences` is the list of values accepted in the token's `aud` claim, such as `api://cma-server` if that is the identifier under which you registered the server in your identity provider.